Sheet-music catalogues reach an orchestra librarian's app as PDFs. The developer's instructions for reading them define the PDF format, note that many libraries exist, recommend one, and mention installing it with pip. That prose runs to approximately 150 tokens.

In an Agent Skill on Claude Platform, a concise section covers the same task in approximately 50 tokens, about a third of the cost. It names the library and shows the Python code:

````markdown
## Extract PDF text

Use pdfplumber for text extraction:

```python
import pdfplumber

with pdfplumber.open("file.pdf") as pdf:
    text = pdf.pages[0].extract_text()
```
````

The saving comes from an assumption: Claude already has information about PDFs and about how libraries work. Once Claude loads `SKILL.md`, the roughly 100 extra tokens would compete with conversation history and other context.